A developer's agent edits product descriptions in an online shop's admin panel. Her handler sends all keyboard input down one path, so the word "Enter" ends up written into the field instead of the key being pressed.

Claude Platform's browser use tool (`browser_toolset_20260801`) separates the two actions, although both members have a `text` parameter. `type` enters `text` as a literal string at the current focus. `key` reads `text` as keys to press, in one of three forms:

- a single key, such as `"Enter"`
- a chord joined with `+`, such as `"ctrl+a"`
- a space-separated sequence, such as `"Backspace Backspace"`

`key` also takes an optional `repeat` from 1 to 100, with a default of 1. This `key` input presses Backspace five times:

```json
{ "text": "Backspace", "repeat": 5 }
```

Her executor, which runs the calls in her browser, needs a separate handler for each member and should validate `repeat` itself.